**Q: I log usage for a multi-turn chat on the Claude API, and the cache read number creeps up every turn. Is there a pattern I can check it against?**

There is one for incremental prompt caching, where the `cache_control` breakpoint moves to the newest user message each turn. A turn's `cache_read_input_tokens` equals the previous turn's read plus the previous turn's `cache_creation_input_tokens` (its cache write). The Claude Cookbook example from August 14, 2024, run on claude-sonnet-4-5, showed it exactly:

- Turn 2 read 187,360 tokens (0 read plus 187,360 written on turn 1).
- Turn 3 read 187,396 tokens (187,360 plus 36).
- Turn 4 read 187,654 tokens (187,396 plus 258).

The read count rises because what one turn writes is available for the next turn to read.